A logistics company runs its route-planning service in a Google Cloud project. Finance pays vendors through the Google Cloud bill, and the platform team grants every permission through Google Cloud IAM, Google's identity and access management system. The developer wants to add Claude to summarize delivery exceptions while keeping those arrangements.

Claude Models on Google Cloud (Anthropic managed) fits this case. It is the Claude API operated by Anthropic and reached through a Google Cloud project. Three parts come from Google's side: the service authenticates with Google credentials, access is controlled by Google Cloud IAM, and charges go through Google Cloud Marketplace billing. Anthropic runs the API that answers the requests. The logistics team therefore signs in the Google way, manages who may call Claude in IAM, and pays through Marketplace.